A museum consortium wants an agent that catalogs scanned artifacts, with tool calls running on machines it manages. Its cloud account is with Google, and the team asks whether it can still check the job backlog and halt runs.

It can. Self-hosted sandboxes in Claude Managed Agents come with operations for reading queue depth and for stopping sessions and workers. They are in beta under the header `managed-agents-2026-04-01` on three platforms: the Claude API, Claude Platform on AWS, and Claude Models on Google Cloud (Anthropic managed). Supported models include `claude-opus-5-6` and `claude-sonnet-5-6`.

Google Cloud adds one task to the plan. A worker is the process that claims queued work and handles the session, and on that platform the team writes its own, which calls the Environments Work endpoints.